The Advisor tool is not offered by Claude in Microsoft Foundry under either hosting option, Hosted on Azure or Hosted on Anthropic. It shares that status with Claude Managed Agents, the Message Batches API, the Models API, the Admin API and the Compliance API. Most Claude features do work on Foundry. To check any other feature, open its page and read the **Availability** section, which says whether Foundry supports it and with which hosting option.